The figures 430,000+ vetted companies, 150+ countries, and 300K+ verified client reviews describe a pool of business-to-business service-provider data that Claude users can reach through the Claude marketplace. All three numbers are the provider's own claims, stated in the marketplace listing for Clutch.co, which brings the search for agencies and consultants into Claude.